# Interview notes: four Claude API questions for a Java candidate

An interviewer can use these prompts to check familiarity with the Anthropic Java SDK. All four features are non-beta, so a candidate who reaches for `client.beta().messages()` has chosen the wrong path.

**"Run an Agent Skill and save what it produces."** A good answer names the three request types, `ContainerParams`, `SkillParams` and `CodeExecutionTool20260521`, and fetches the output with `client.files().download(fileId)`.

**"Where would you find the id of a generated file in a response?"** Listen for the chain. For a content block `block`, call `block.bashCodeExecutionToolResult()`. On that result, `r`, call `r.content().bashCodeExecutionResultBlock()` and then `.content()`, whose entries each expose `.fileId()`. A strong candidate adds that `block.codeExecutionToolResult()` must be checked as well.

**"Set up programmatic tool calling."** The types involved are `CodeExecutionTool20260120`, `Tool` and `ContentBlockParam`. The answer has one step on the tool definition and one on the following request:

```java
// on the tool
.addAllowedCaller(Tool.AllowedCaller.CODE_EXECUTION_20260120)

// on the next request
.container(response.container().get().id())
```

As a follow-up, ask which code execution class appeared in the Skills answer. The dates differ: `CodeExecutionTool20260521` for Agent Skills and `CodeExecutionTool20260120` for programmatic tool calling.

**"Send a message on behalf of a user profile."** Profiles have a service of their own, `client.userProfiles()`, offering `create(...)`, `retrieve(id)` and `list()`. The candidate should take the profile id that comes back and set it on `MessageCreateParams` with `.userProfileId(id)`.